Marcus administers his company's developer tools and is about to disconnect an old code-hosting account. Several teammates have nightly jobs on its repositories, and he wants to know which of them will be switched off.

The answer changed in Claude Code 2.1.334. In Claude Code on the web, unlinking a GitHub account no longer turns off members' own scheduled tasks on that account's repositories. The change has a limit: scheduled tasks that run under Claude's agent identity are still turned off.

So Marcus sorts the jobs into two groups before he unlinks. Tasks that belong to individual members are not turned off by the unlinking. Tasks run under Claude's agent identity are, and those are the ones he warns the team about.